**My colleagues glaze over whenever I talk about building on top of our ML models. How did Cox Communications get skeptics to understand that idea?**

Mostly through repetition, according to Eric Pace, Head of AI at Cox Communications. In a Q&A with Anthropic published June 25, 2026, he said that when people hear about extending machine-learning models, they ask what you're even talking about. His method was this: "So you tell the same story a thousand times, you get Claude to help you rewrite it, and you have the conversation once more." He also described a signal for moving on from explanation. Once the idea clicks in the room, the ideas start flowing, and Pace said that is the moment to go build something together.